"Structural" is the verdict in `/claude-api hillclimb` categorization when any one of three signs appears among the remaining eval failures of a Claude-powered app. First, the needed content is already in the tuned artifact but the model did not reach it. Second, the same review finding comes back across rounds. Third, a single dimension, such as a language or a provider, underperforms regardless of which feature a round targets. The response is to reorganize the artifact.